# Worked Example: Archiving a Zoom Meeting's AI Content

The AI Companion Integration guide in the partner-built Zoom plugin (anthropics/knowledge-work-plugins) includes a pattern called compliance archival, which stores all of a meeting's AI-generated content in one record. It combines three things: the meeting summary, the transcript, and the conversations held in the panel of AI Companion, Zoom's set of AI features.

Panel conversations come from Zoom's Conversation Archives API, which the guide marks as new in September 2025. The request is keyed by user ID and carries a bearer access token.

```javascript
async function getConversationArchives(userId) {
  const response = await fetch(
    `https://api.zoom.us/v2/users/${userId}/conversation_archive`,
    {
      headers: { 'Authorization': `Bearer ${accessToken}` }
    }
  );
  
  return response.json();
}
```

The archival function runs its three requests in parallel with `Promise.all`. The guide's `getMeetingSummary` and `getMeetingTranscript` helpers fetch the summary and the transcript from Zoom's REST API. The results go to a compliance store along with the meeting ID and an `archivedAt` timestamp.

```javascript
async function archiveMeetingAIContent(meetingId) {
  const [summary, transcript, archives] = await Promise.all([
    getMeetingSummary(meetingId),
    getMeetingTranscript(meetingId),
    getConversationArchives(meetingId)
  ]);
  
  await complianceStore.save({
    meetingId,
    summary,
    transcript,
    aiConversations: archives,
    archivedAt: new Date()
  });
}
```

As written, the pattern passes `meetingId` to `getConversationArchives`, whose parameter is named `userId`.

The guide's three required scopes line up with the three requests. `meeting:read:admin` reads meeting data including summaries, `recording:read:admin` opens recordings and transcripts, and `user:read:admin` reads user data for archives.